**Updating resources with `ant apply`**

`ant apply` in the Anthropic CLI handles updates to Managed Agents resources as well as creation. To change a resource it manages, edit the resource's file and run the command again. An edited agent receives a new version, and whatever references the changed resource is updated during that same run.

```sh
# after editing the file
ant apply agents/summarizer.md
```